Lucia coaches account managers, and her complaint about AI tools is that they spot a problem and then advise "monitor closely". She is looking for a sample of advice specific enough to act on.

The reference answer for account A-2201 in the account-intelligence breakout of Anthropic's Agent SDK workshop provides one. The customer's executive sponsor, David Oyelaran, is leaving, and the recommended play has four steps. First, treat the account as a champion transition and not as a standard renewal. Second, get an introduction to David's replacement as soon as that person is named, with the value story ready: usage data, December quarterly review feedback and the "essential" quote. Third, deepen the relationship with day-to-day owner Sarah Vance, the best remaining advocate. Fourth, move the renewal conversation earlier if possible, while David can still give a warm handoff.